**Reading project status, client feedback and team alignment from email**

To learn where a project stands, what clients have said or how well a team is aligned, a user can have Claude work from email. Claude opens the threads, looks at patterns in the communication and pulls insights out of the correspondence. The email comes from Microsoft Outlook, which Claude reaches by way of the Microsoft 365 connector that Anthropic released on October 16, 2025.